When a Claude Managed Agents session should name a particular agent version, the plain form `.agent(agent.id())` has no place to state it. The Anthropic Java SDK also accepts an object that carries both the agent ID and the version, and that beta class is `BetaManagedAgentsAgentParams`.

```java
var agentRef = BetaManagedAgentsAgentParams.builder()
    .id(agent.id())
    .version(agent.version())
    .build();

var session = client.beta().sessions().create(SessionCreateParams.builder()
    .agent(agentRef)
    .environmentId(environment.id())
    .asyncTools(BetaManagedAgentsSessionAsyncToolsEnabledParams.builder().build())
    .build());
```